# Where the Linear bridge gets its agent and environment IDs

The Linear × Claude Managed Agents bridge, a quickstart in anthropics/claude-quickstarts, needs two Anthropic resources: an agent and an environment. After authenticating with `ant auth login` or an exported `ANTHROPIC_API_KEY`, a developer creates both with one command of the `ant` CLI:

```bash
ant apply agents environments
```

The command records the two IDs in a lockfile, `claude-lock.json`, and the bridge loads them from there when it starts. They do not need to be copied into `.env`.

Location matters. The bridge looks for the lockfile beside `package.json`, so running the command from another directory leaves the file in that other place. A missing file, or one left incomplete because the command stopped partway, produces `FATAL: no agent or environment ID`. Rerunning the command in the bridge's directory and reading its error is the remedy.

One way for the command to stop partway is a 409 on the environment. Environment names are unique per workspace, so the call fails if `quickstart-linear-assistant-env` already exists there. The environment is created first, which means the agent isn't created either, and `ant apply` cannot adopt an existing resource. There are two ways out: change `name` in `environments/linear-assistant.yaml` and run the full command again, or delete that file, set the existing environment's ID as `CLAUDE_ENVIRONMENT_ID` in `.env`, and run `ant apply agents`.

IDs can also come from the wrong place. At startup the bridge prints `Using agent ... (from ...)`. When it reads `from CLAUDE_AGENT_ID`, no lockfile entry exists and an ID from `.env` is in use, which can make the agent answer with an old prompt or model. Applying again or deleting the stale lines fixes it. A `.env.local` left from the cookbook version causes the same symptom, since Bun loads it over `.env`; delete it.